Java and PHP developers who configure tool permissions for Claude Managed Agents (beta) write camelCase where Python uses underscores. The toolset-wide permission policy, `default_config.permission_policy` in Python, becomes `defaultConfig.permissionPolicy`. The array that lists MCP servers changes from `mcp_servers` to `mcpServers`. The field that ties an MCP toolset to its server, `mcp_server_name` in Python, is spelled `mcpServerName` in both of these SDKs.